After moving to a new workstation, a site reliability engineer named Dana brings her old Claude Code settings along. A plugin listed in those settings doesn't load, and she never ran an install command that could have printed an error.

She should type `/plugin` in a Claude Code session and open the **Errors** tab, which is the panel's list of load failures. There she finds `Marketplace "claude-plugins-official" not found`. That message appears in the tab when a plugin listed in the settings names a marketplace, a catalog Claude Code installs plugins from, that hasn't been added.

In Dana's case the missing one is the official marketplace, so she adds it:

```text
/plugin marketplace add anthropics/claude-plugins-official
```

`/plugin marketplace list` shows it once the add has worked.